`Anthropic::Beta::BetaMessageParam` is a union of three classes in v2 of the Claude API Ruby SDK (API version `2026-10-21`), one for each role. The non-beta `Anthropic::MessageParam` has the same structure, made up of `Anthropic::UserMessageParam`, `Anthropic::AssistantMessageParam`, and `Anthropic::SystemMessageParam`. Code that constructs or inspects message instances is affected. Messages written as plain hashes require no edits.